Kwame, an operations analyst, wrote a hook that allows calls to one of his MCP tools. In a Cowork cloud session running in auto mode, a permission prompt appears for that tool anyway, and he suspects that his hook is broken.

A change in Claude Code version 2.1.314 accounts for the prompt. In Cowork cloud sessions, auto mode now counts a hook's allow of an MCP tool call as no answer. The decision then goes to the classifier or to a permission prompt. Kwame's hook can return its allow correctly and still not settle the call. The change is stated for a specific combination: auto mode, Cowork cloud sessions, and MCP tool calls. When the prompt appears, Kwame answers it, and otherwise the classifier decides.